**For an OAuth vault credential in Claude Managed Agents, do the refresh token and client secret sit next to the access token?**

No, both are nested deeper. An `mcp_oauth` credential (an OAuth credential for an MCP server, stored in a vault) groups refresh details in a `refresh` hash inside `auth`. That hash contains `token_endpoint`, `client_id`, `scope`, `refresh_token` and `token_endpoint_auth`. The client secret goes one level further down, inside `token_endpoint_auth`. In Ruby, for Slack:

```ruby
refresh = {
  token_endpoint: "https://slack.com/api/oauth.v2.access",
  client_id: "1234567890.0987654321",
  scope: "channels:read chat:write",
  refresh_token: "xoxe-1-...",
  token_endpoint_auth: {
    type: "client_secret_post",
    client_secret: "abc123..."
  }
}
```

In this example `scope` is a single string with a space between the two scopes. Pass the hash as `refresh:` within the `auth:` argument of the beta method `client.beta.vaults.credentials.create`, alongside `type`, `mcp_server_url`, `access_token` and `expires_at`.